**Remote and network files are outside a rewind**

An agent that changes a file in a remote or network location can't count on a rewind to bring the earlier version back, because such files are never tracked. Only local files fall within the scope of file checkpointing, the Claude Agent SDK mechanism (in both Python and TypeScript) that backs up files before the Write, Edit, or NotebookEdit tools modify them and restores them on request.